Preparing a fall 2025 course on backend programming, an instructor wants students to build a campus-events chatbot on Claude in Java, Go or Ruby. She would rather not teach from a pre-release library, so she checks when each official Anthropic SDK left beta.

All three had reached a first stable release by late May 2025:

| SDK | Earlier step | First stable release |
|---|---|---|
| Java | beta | March 31, 2025 |
| Ruby | launched in beta on April 9, 2025 | May 21, 2025 |
| Go | moved from alpha to beta on March 31, 2025 | May 22, 2025 |

Java came first, on the same day that the Go SDK entered beta. Ruby followed, and Go arrived one day after Ruby. The PHP SDK (August 27, 2025) and the C# SDK (September 8, 2025) launched in beta only later.